Team-wide standardization, pre-packaged automation bundles or a need for several related skills point to a Claude Code plugin. Security or performance expertise, parallel review and background quality checks point to a subagent. Formatting or linting after edits, blocking edits to sensitive files, and validation through tests or type checks point to a hook. These rules for choosing among automation types come from the decision framework of the claude-automation-recommender skill, shipped in the claude-code-setup plugin in anthropics/claude-plugins-official.